# Troubleshooting: AWS sign-in for Code sessions over SSH in Claude Desktop on 3P

**Symptom.** Claude Desktop on 3P works with Amazon Bedrock on the user's computer, but a Code session over SSH to a remote host can't sign in to AWS. Check the host's AWS setup against the credential type in use.

**The app uses in-app AWS sign-in (IAM Identity Center inside the app).** On a Linux or macOS host, the SSH session needs a host profile that uses the configured account and the role in `inferenceBedrockSsoRoleName`. Have the user run `aws configure sso --use-device-code` on the host. A missing browser on the host is no obstacle.

**The app uses a named profile (`inferenceBedrockProfile`).** The session signs in with the Linux or macOS host's profile of that name. Confirm that this user has the profile on this host, since it is required for each user on each host. If `claudeCodeProcessWrapperEnabled` is on, the host's launcher leads. When you create the missing profile, grant inference access and nothing more, because the `aws` commands that Claude runs on the host use the same profile.

**The AWS files are in the wrong place.** `inferenceBedrockAwsDir` names the folder for the AWS config and credentials files. SSH sessions look for that same folder under the user's home folder on the host. A folder that lies outside the home folder on the local computer means that the sessions need a launcher.

**No profile name is set.** With `inferenceBedrockProfile` unset, the `default` profile applies, but it is never taken from `~/.aws`. A `default` profile in `~/.aws` also calls for a launcher.